Earlier turns should stay unchanged in Messages API conversations with Claude Opus 5.6, and every thinking block should be sent back. This step covers migrations from Claude Opus 5.5, 5, 4.8, 4.7, 4.6, 4.5, 4.1, Claude Sonnet 5.5, and Claude Sonnet 5. A related rule applies if you use several accounts: keep each conversation in its original account or a linked one. The account rule is listed for the same Opus models and for Claude Sonnet 5.